**`error.type` on refused managed settings events**

`error.type` states why Claude Code stopped a session. On the `claude_code.managed_settings_resolved` OpenTelemetry event (Claude Code v2.1.274 or later), it is present only when `managed_settings.trigger` is `"refused"`. Its values include:

- `"helper_failed"`: a policy helper run failed.
- `"consent_rejected"`: the user rejected the security approval dialog for server-managed settings.
- `"force_refresh_failed"`: the settings fetch that `forceRemoteSettingsRefresh` requires failed.
- `"gateway_rejected"`: a Claude apps gateway answered the managed settings load with HTTP 403.
- `"_OTHER"`: the cause has no dedicated value.

Interactive sessions in a folder the user hasn't trusted don't export the refusal event.